**Getting the rest of a Claude answer that was cut off**

*Claude's long answers stop midway with `max_tokens`. Can I get the remainder?*

Yes. That `stop_reason` means the Messages API response reached your `max_tokens` limit. Accumulate the text, then send the original prompt, the accumulated text as an assistant message, and a user request to continue. Repeat until the stop reason changes or you hit an attempt cap. In Python:

```python
def get_complete_response(client, prompt, max_attempts=3):
    messages = [{"role": "user", "content": prompt}]
    full_response = ""

    for _ in range(max_attempts):
        response = client.messages.create(
            model="claude-opus-5-6", messages=messages, max_tokens=4096
        )
        full_response += next(
            (block.text for block in response.content if block.type == "text"), ""
        )
        if response.stop_reason != "max_tokens":
            break
        messages = [
            {"role": "user", "content": prompt},
            {"role": "assistant", "content": full_response},
            {"role": "user", "content": "Please continue from where you left off."},
        ]

    return full_response
```

With Resumable Messages (beta) enabled, this pattern can lose text, so resume the turn instead.